Month end floods an invoice-reconciliation product with jobs, and its fixed set of three machines falls behind. The developer currently adds machines by hand when customers complain, and wants a number that an autoscaler can follow.

For self-hosted Claude Managed Agents (beta), that number is `depth`, a field returned by `GET /v1/environments/{environment_id}/work/stats`. It counts the work items waiting to be claimed by a worker, the process that handles sessions on the developer's machines. Its intended uses are scaling the worker fleet and alerting on backlog. In the Python SDK:

```python
import os

import anthropic

client = anthropic.Anthropic()

stats = client.beta.environments.work.stats(os.environ["ANTHROPIC_ENVIRONMENT_ID"])
print(stats.depth)
```

The C# and Go SDKs spell the field `Depth`. Items that a worker has claimed but not acknowledged are counted in a different field, `pending`.